A morning digest and a later ad-hoc check can both run on one day and point to the same file path. To keep the earlier results, the later run is added as a new section with a timestamped subheader instead of replacing the file. What lands on disk is the full Markdown digest exactly as it appears in chat, with the work-product header, source tags and verify-citations footer included. Anthropic's reg-feed-watcher skill, in the claude-for-legal repository's regulatory-legal plugin, writes its files this way.